**How can I see every version of one of my skills through the Claude API?**

Call List Skill Versions, an endpoint in the beta part of the Claude API reference. It is a GET request to `/v1/skills/{skill_id}/versions`, where `{skill_id}` is replaced with the identifier of the skill that you want to inspect. The call covers one skill at a time. Results come back as a paginated list, so a skill with many versions may take several requests to read in full.

```bash
curl https://api.anthropic.com/v1/skills/$SKILL_ID/versions \
    -H 'anthropic-version: 2026-10-21' \
    -H "Authorization: Bearer $ANTHROPIC_API_KEY"
```

Set `SKILL_ID` to the skill's identifier and `ANTHROPIC_API_KEY` to your key before running the command.